Running without thinking is possible on certain Claude models, and a developer does not have to guess which: the answer can be looked up through the Models API. How to do the lookup is part of the thinking page, `https://platform.claude.com/docs/en/build-with-claude/thinking.md`. A Claude API developer who keeps thinking in use will find more there, such as the display options (with beta headers and streaming behavior) and which models write progress updates.